**Q: In the Zoom plugin's virtual camera and mic samples, the send loop runs right inside the start callback, doesn't it?**

It doesn't. The Windows Meeting SDK examples in the Zoom plugin of anthropics/knowledge-work-plugins launch a separate detached thread when the SDK calls `onStartSend` (camera) or `onMicStartSend` (microphone). Stopping is done with a flag: `onStopSend` and `onMicStopSend` set `running_` to false. The camera version looks like this:

```cpp
void onStartSend() override {
    // SDK is ready - start sending frames in a separate thread
    std::thread([this]() { PlayVideo(); }).detach();
}

void onStopSend() override {
    // Stop sending frames
    running_ = false;
}
```

The loop also ends once the stored sender pointer is null. The video loop's condition is `while (running_ && video_sender_)`, and the audio loop checks `audio_sender_` in the same way.